Needing host-specific injection and failing to work with external iframe sources were the two flaws that ruled out one communication design for MCP Apps, an extension to the Model Context Protocol (MCP). The design in question was a global API object through which a UI would reach its host. SEP-1865 (created 2025-11-21, Final status, kept as a historical record) marked it as rejected and picked JSON-RPC messaging, while allowing that the server/UI side may still gain syntactic sugar.